Teams that already run self-hosted sandboxes with the hosted Claude Managed Agents service have part of the setup for their own server in place. The workers in use there, which poll for work, can carry over, though not with their current configuration. Reconfigure each one to point at the self-hosted Claude Managed Agents server.